An agent on the Claude API can issue dozens of parallel tool calls in a single turn without pushing the previous request's prompt cache entry out of reach. The reason is how positions are counted: adjacent `tool_use` blocks collapse into a single position, and adjacent `tool_result` blocks collapse into another. Those counts feed the 20-position lookback window, the distance each cache breakpoint searches backward to locate an earlier entry.